The team behind a macOS screenplay editor wants to try a Claude model whose ID doesn't show up in Xcode's autocomplete. They look for an initializer that takes only a string and find none.

That gap is deliberate. In Claude for Foundation Models (the beta Swift package for Apple's Foundation Models framework, targeting the OS 27 betas), no shorthand guesses what an unknown model supports. The package chooses request fields from a model's declared capabilities, and a field the model rejects causes a hard error. For an ID that isn't compiled in, the developer builds a `ClaudeModel` and states what it accepts:

```swift
let model = ClaudeModel(
  id: "claude-experimental-x",
  capabilities: .init(samplingParams: false, effortLevels: [.low, .high])
)
ClaudeLanguageModel(name: model, auth: auth)
```

This example declares no sampling parameters and two effort levels, `low` and `high`. The team substitutes its real ID and what that model accepts; `auth` holds the credential.